`mcp-proxy` and `mcp-gateway` both refer to the proxy, the Anthropic component that routes requests to your private MCP servers in an MCP tunnel on Claude Platform (research preview). `mcp-proxy` is the image name, the Compose service name and the Helm container name. `mcp-gateway` shows up in configuration: the path inside the container is `/etc/mcp-gateway/config.yaml`, and the Helm values use the prefix `gateway.config.*`.